Before turning on Claude Cowork, an owner should open **Organization settings > Capabilities** and check the network access settings under **Code execution**, since Cowork follows the organization's current network egress permissions. Web fetch, web search, artifacts, and MCPs, with Claude in Chrome among them, all sit outside those permissions. This guidance is for Team and Enterprise organizations whose members see Chat and Cowork as separate options.